**Deprecation date for the separate chat and Cowork experience**

The deprecation date for the separate chat and Cowork experience, if a Claude Enterprise organization has one, appears in the email sent to the organization's admins. After it passes, Cowork, Cowork in the cloud, and Chat and Cowork unified are no longer separate custom role capabilities. Members on custom roles who have Chat in any of their roles will have unified Claude, the experience that combines chat and Cowork, including its agentic capabilities. This holds even if Chat and Cowork unified or Code execution and file creation was turned off.